**Is there some minimum token count a chat has to reach before the Claude API lets me request a summary of it?**

With on-demand compaction (beta, header `compact-2026-09-04`), the timing belongs to your application. You may send a request with `"compaction": {"type": "summarize"}` after any completed turn, and Claude returns a summary block in place of a reply.

In practice, you pick a limit of your own that sits below the model's context window. After each turn, estimate how big the next request will be, compare the estimate with the limit, and compact once it's over. The limit has to be under the window because the conversation must still fit the window when you send it for summarizing. Set it near your real input budget.